# Pre-merge checklist for upgrading an MCP tunnel with Argo CD

Use this list before merging a change that moves a Claude Enterprise MCP tunnel to a new release through Argo CD. Where Argo CD has no instructions of its own, the Helm instructions apply. The same rule covers `kubectl apply`, including Kustomize.

**1. Is the tunnel upgradable at all?** Look at its page in **Organization settings > Tunnels**. The banner "This is a beta tunnel" means that it runs Helm chart 2 (or earlier) or the research preview's Docker Compose file. Such a tunnel has to be replaced, after the research preview upgrade checks. Go by the banner, not by the **Beta** badge.

**2. Which install does the change name?** Chart 3 must never be deployed over a research preview install of chart 2. Argo CD has nothing that stops it from replacing that install, and neither does applied `helm template` output. Check the named install against the list of earlier versions.

**3. Were signatures checked by hand?** Anthropic's release workflow signs the chart and the two images, `tunnel-gateway` (the proxy) and `tunnel-client`. Argo CD, Helm and Docker check none of those signatures, so someone must do it before every install or upgrade.

**4. Was the chart rendered and read?** Run this in the directory that contains `values.yaml`, filling in the verified version and digest:

```bash
helm template mcp-tunnel \
  oci://us-docker.pkg.dev/anthropic-public-registry/charts/tunnel:<chart-version>@<chart-digest> \
  -n mcp-tunnel \
  -f values.yaml > rendered.yaml
```

An install with a different install name uses that name wherever `mcp-tunnel` appears, in every step and command.

**5. Is every image accounted for?** Each `image` in `rendered.yaml` needs a digest that the team verified or built for this release. Otherwise the upgrade stops here.